**Q: Minimal valid request for the Linked billing unlink endpoint? And what breaks if I drop pieces?**

```bash
curl https://api.anthropic.com/v1/user_profiles/uprof_01HV9Z/unlink \
  -H "authorization: Bearer $ANTHROPIC_AUTH_TOKEN" \
  -H "anthropic-version: 2026-10-21" \
  -H "anthropic-beta: user-profiles-search-2026-08-30" \
  -H "content-type: application/json" \
  -d '{"oauth_app_id": "clid_01ABcDeFgHiJkLmNoPqRsTuV"}'
```

`ANTHROPIC_AUTH_TOKEN` holds the access token of your app's operator service account. The `oauth_app_id` field carries your app's client ID and is required: omit it, or send a value that isn't shaped like a client ID, and the response is `400`. Omit the `anthropic-beta` header and the response is `404`, the same status that you get when the user profile in the path doesn't exist. On a `404`, inspect both the header and the `uprof_…` ID. The endpoint is part of Claude Platform OAuth, a Beta Service, so details can change.